**My desktop subclass needs its own constructor argument for the VNC connection. How do I keep `confirm` and `configs` working, and tear down cleanly?**

Accept the toolset options as `**options` and forward them to the base class with `super().__init__(**options)`. Then store your connection. For teardown, override `close()` and call `super().close()` before you close the desktop connection. That order makes sure no call is still using the desktop at the moment it closes. This pattern is for `BetaAbstractComputerToolset20260801`, the beta computer use class in the Claude Python SDK, and `display` stands for your own wrapper around the VNC client:

```python
class MyDesktop(BetaAbstractComputerToolset20260801):
    def __init__(self, display, **options):
        super().__init__(**options)
        self.display = display

    def close(self) -> None:
        super().close()
        self.display.close()
```